Claude Security rests on a rationale that Anthropic stated when announcing its public beta. Anthropic said AI is compressing the timeline between vulnerability discovery and exploitation. It said that today's models are already highly effective at finding flaws in software code, and that the next generation will be particularly effective at autonomously exploiting those flaws. Anthropic believes the right response is to give defenders access to frontier capabilities, through Claude directly and through its partners.